**I just finished reading through our Claude API workflow code, and my draft summary says "caching should save about two seconds." Is it fair to put that in the ticket?**

Take the seconds out, because you haven't timed anything. A figure in seconds should come only from real timing, and a number derived from reading code will be mistaken for a measurement. Until a change has been timed, size it as largest, medium or small.

The ticket does need one firm statement: which term of the latency equation, the breakdown of a task's total wait into its parts, is the biggest, along with the evidence for it. For example: "Largest term: a long prompt read again, uncached, on every call, as seen in the request-building code. Prompt caching: largest, not yet timed."